`ADDITIONAL_GUARDRAILS` is the Python string in Anthropic's Acme Insurance customer support agent that stores dos and don'ts for how Claude interacts with customers. The rules are written as a numbered list. Anthropic advises including important instructions of this kind in a support prompt for the Claude API, and they might be drawn from brand guardrails or support policies.

```python
ADDITIONAL_GUARDRAILS = """Please adhere to the following guardrails:
1. Only provide information about insurance types listed in our offerings.
...
5. Do not mention any competitor's products or services.
"""
```